When the Zoom Meeting SDK Web UI loads but the join does not go through, the likely cause is a wrong role, a wrong ZAK or a wrong password field, or else invalid meeting data. A ZAK is the credential that host start flows use when needed. The partner-built Zoom plugin for Claude gives this mapping as the second branch of the Fast Decision Tree in its Meeting SDK Web 5-Minute Preflight Runbook.